**Turning off scheduled tasks in a Claude Code session**

If `/loop` and `CronCreate` are unavailable in Claude Code and previously scheduled tasks have stopped firing, session-scoped scheduled tasks may have been switched off. Switching them off does more than block new tasks, since it also halts existing ones, even those running mid-session. Claude Code behaves this way when the environment variable `CLAUDE_CODE_DISABLE_CRON` has the value `1`, for example under the `env` key of a `settings.json` file:

```json
{
  "env": {
    "CLAUDE_CODE_DISABLE_CRON": "1"
  }
}
```